Fast mode in Claude Code costs more per token in exchange for speed, and a saved `fastMode: true` normally carries it into new sessions. To make people ask for it each time with `/fast`, add this to a user, project, local or managed settings file:

```json
{
  "fastModePerSessionOptIn": true
}
```

The key is a Boolean and is `false` unless you change it. Passing `fastMode: true` through `--settings` continues to enable fast mode for that one session, except when the opt-in key comes from managed settings.